# Markdown Habits Compared with Slack mrkdwn

Standard Markdown and Slack's markup syntax, mrkdwn, differ in several places. The slack-messaging skill, part of the partner-built Slack plugin in anthropics/knowledge-work-plugins, tells Claude always to write Slack messages in mrkdwn and names four Markdown habits to drop.

**Bold.** Markdown doubles the asterisks, while mrkdwn uses one on each side. Italic text in mrkdwn takes underscores (`_text_`), and strikethrough takes tildes (`~text~`).

```
Markdown:  **bold**
mrkdwn:    *bold*
```

**Links.** The Markdown form puts the text in square brackets and the address in parentheses. Slack reverses the order and changes the punctuation: the URL comes first, a pipe separates it from the display text, and angle brackets enclose both.

```
Markdown:  [text](url)
mrkdwn:    <url|display text>
```

**Headers.** Slack has no support for Markdown headers. The substitute is a line that holds only bold text.

```
Markdown:  ## headers
mrkdwn:    *bold text*
```

**Horizontal rules.** Slack does not render `---`, so the skill says not to use it.

Angle brackets serve a second purpose in mrkdwn, which is the mention. A mention refers to a person or a channel by ID. For a user, the ID follows an `@` sign, and for a channel, the ID follows a `#` sign. The IDs below are only examples and would be replaced with real ones from the workspace:

```
User mention:     <@U123456>
Channel mention:  <#C123456>
```